**Questions and answers on less familiar Zoom Meeting SDK controllers**

The Zoom plugin in anthropics/knowledge-work-plugins lists the Windows Meeting SDK's controllers, the feature singletons reached from the meeting service, along with the getter for each.

*How does an app check end-to-end encryption status?*
It uses the cross-platform `IMeetingEncryptionController`, whose getter is `GetInMeetingEncryptionController()`.

*Where do reminders, configuration and list objects live?*
Meeting reminders and notifications belong to `IMeetingReminderController` (`GetMeetingReminderController()`). Meeting behavior is configured through `IMeetingConfiguration` (`GetMeetingConfiguration()`). SDK list objects are created by the factory `IListFactory` (`GetListFactory()`). All three are cross-platform.

*How are breakout rooms and AI Companion reached?*
Breakout rooms start at `IMeetingBOController` (`GetMeetingBOController()`), and AI Companion features start at `IMeetingAICompanionController` (`GetMeetingAICompanionController()`). Both are cross-platform, and both have Level 3 helpers, the objects one step further down that serve specialized sub-features. For breakout rooms the path looks like this:

```cpp
IMeetingBOController* boCtrl = meetingService->GetMeetingBOController();
IBOCreator* creator = boCtrl->GetBOCreatorHelper();
```

*What does AAN stand for?*
The plugin's singleton hierarchy guide describes `IMeetingAANController` as covering Advanced Audio Networking. It is Windows-only and comes from `GetMeetingAANController()`.

*Which controllers handle remote support and broadcast production?*
According to the same guide, remote support features belong to `IMeetingRemoteSupportController` (`GetMeetingRemoteSupportController()`), while production studio and broadcast features belong to `IMeetingProductionStudioController` (`GetMeetingProductionStudioController()`). Neither is cross-platform; both exist only on Windows.